**Four things to check when something breaks after leaving the cloud**

If a Claude Managed Agents (beta) agent worked in Anthropic's cloud environment and fails once its tools run on your machines, see whether it depended on a cloud-only feature. Did it use a runtime or package that came preinstalled? Did it take environment variable credentials from a vault? Did it rely on repository skill discovery? Did its sessions use `file` or `github_repository` resources? All four stop working when sessions move to a self-hosted sandbox, which is the `self_hosted` environment.